A trip-planning assistant resends a longer history with every message, and most of that history was already sent on the previous call. Claude API prompt caching lets each later request reuse the whole prior conversation when the application puts a breakpoint at the end of the newest turn, on its last content block:

```json
// Last content block of the last user turn
messages[-1].content[-1].cache_control = {"type": "ephemeral"}
```

Older breakpoints are not wasted as the chat moves on. They remain valid read points, so cache hits accumulate as turns are added.